**A final figure that never influenced a choice**

Teams with a large eval for their Claude app, roughly 150+ cases, sometimes want a closing score from cases that had no say in which round of changes was kept. Achieving that means leaving the test cases unscored until iteration ends and letting a different group, scored each round, pick the winner. That group is the validation slice, carved out as a third part beside train and test. It is optional, and most evals do not repay the added record-keeping.